**Q: Quick check before I write a report query: BigQuery times are in UTC unless I do something about it, correct? And what do other warehouses use for time zones?**

Correct. The SQL dialect reference in Anthropic's data-context-extractor skill, from the knowledge-work-plugins repository, says BigQuery keeps times in UTC by default and lists `TIMESTAMP_TRUNC()` as its timestamp function.

Other dialects get different notes. Snowflake separates two types: `TIMESTAMP_NTZ` has no timezone, and `TIMESTAMP_TZ` includes one. PostgreSQL/Redshift performs timezone conversion with `AT TIME ZONE 'UTC'`. MySQL converts between timezones with the `CONVERT_TZ()` function.